A regional sales director usually cares about her own accounts, but this week she wants a company-wide picture of who might be ready to buy. She isn't sure how to phrase the request so Claude looks beyond her patch.

In the partner-built Common Room plugin, the `Me` context guide has Claude filter account research, prospecting and briefing results to the user's own segments, the ones shown under "My Segments", unless the user asks for a broader view. The guide gives a pair of examples:

> Default: "Show me accounts showing buying signals" -> scope to My Segments
> Override: "Show me all accounts in the workspace showing buying signals" -> remove segment scope

The director can use the second wording. Asking for all accounts in the workspace is an explicit request for the wider view, so the segment filter comes off.